Code that expects an output store ID the instant a dream reports `running` can come up empty-handed. In Claude Managed Agents (Dreams are a research preview on the Claude API), a dream reorganizes a memory store into a separate one, and its workflow must clone the input store before the new store's ID is reported. That happens shortly after running begins. The place to find the ID is the dream's `outputs` array, named `Outputs` in the C# and Go SDKs.